A lab-instrument company has finished a desktop driver for its calibration software. The engineer now needs to connect it to Claude and shut the display down without cutting off an action midway.

With the Claude Python SDK's computer toolset (beta), the driver works as a context manager and goes directly into the tool runner's `tools` list. Here `MyDesktop` is her `BetaAbstractComputerToolset20260801` subclass, `display` is her desktop wrapper, and `ask_user()` is her function that asks a person:

```python
from anthropic import Anthropic

client = Anthropic()
with MyDesktop(
    display,
    confirm=lambda context: ask_user(f'Allow the "{context.member}" tool?'),
) as desktop:
    runner = client.beta.messages.tool_runner(
        model="claude-opus-5-6",
        max_tokens=1024,
        tools=[desktop],
        messages=[{"role": "user", "content": "Open the calibration panel."}],
    )
    for message in runner:
        print(message)
```

Her `close()` override calls the parent first, so no call is still using the desktop when it closes:

```python
def close(self) -> None:
    super().close()
    self.display.close()
```